**When is an async tool loop actually finished?**

*Code review question. A teammate's Claude Messages API loop returns as soon as `stop_reason` is `end_turn`. Our build tool is async. Approve or request changes?*

Request changes. An async call is one that your application first answers with a `tool_result` whose `status` is `"running"`, sending the real result later. Claude can end its turn while such a call is still running. That response has a `stop_reason` of `end_turn` and contains no tool call, so your teammate's loop exits and the build result never gets sent.

The loop should continue until no call is running. The API doesn't report which calls are running, so your application has to keep that list itself and check it after each `end_turn` before it stops.